**Q: I'm new to Zoom development. A teammate told me the Probe SDK comes from npm as `@zoom/probesdk` and that there's sample code somewhere on GitHub. Did I hear that right?**

You did. The Zoom Probe SDK is distributed as the npm package `@zoom/probesdk`, whose page is https://www.npmjs.com/package/@zoom/probesdk. The sample source code is in the GitHub repository zoom/probesdk-web, at https://github.com/zoom/probesdk-web. The two names differ slightly: the package is `probesdk` under the `@zoom` scope, while the sample repository adds `-web` to the name. Both locations appear in the Probe SDK reference map of the partner-built Zoom plugin for Claude, in the repository anthropics/knowledge-work-plugins.